Calling Claude Models on Google Cloud (Anthropic managed) from Java takes two dependencies whose versions must match and be the latest: `com.anthropic:anthropic-java-google-cloud` alongside `com.anthropic:anthropic-java`. The beta client is built with `AnthropicOkHttpClient.builder()`, and a backend object given to `.backend(...)` selects this platform. That object comes from `GoogleCloudBackend.fromEnv()`, whose class lives in `com.anthropic.googlecloud.backends`.

```java
var client = AnthropicOkHttpClient.builder().backend(GoogleCloudBackend.fromEnv()).build();
```